**Showing the reason to staff while the answer carries on**

A mountaineering-guide app on claude-opus-5-5 wants two things after a mid-answer refusal: a reason for its staff log, and a finished answer for the hiker from a second model. The developer has been searching `content` for an apology sentence to extract.

No such sentence is there. Under fallback credit (beta), when the `fallback_credit_token` can continue the response, the two parts arrive separately. `stop_details.explanation` holds the reason, which suits the log, and `content` holds only what the model produced, which is the basis for the continuation.

The developer should also know what happens to thinking in the continued response. It stays on only when the partial output ended with a server tool result or an MCP tool result. In every other case, such as a route description cut off mid-paragraph, the fallback model resumes the text directly.